**How the Claude apps gateway prices a request**

Spend limits on a Claude apps gateway depend on a usage meter, which reads token counts after every response and adds a cost to the daily, weekly, and monthly counters. The meter tries four sources of rates in order:

1. A `pricing.overrides` row that matches the upstream that served the request. This requires v2.1.227 or later.
2. List price for the upstream model ID, the string sent to the provider, if the Claude Code cost table recognizes it. The table accepts the ID forms of Anthropic, Amazon Bedrock, Google Cloud's Agent Platform, and Microsoft Foundry.
3. List price for the `models[].id` mapped to that upstream ID, used when the upstream string has no model name in it, such as an Amazon Bedrock application-inference-profile ARN or a Microsoft Foundry deployment name. This requires v2.1.218 or later.
4. The unknown-model tier: $5 per million input tokens and $25 per million output tokens. An unplaced ID is therefore never free, and the gateway warns at boot and once per ID at runtime.

The meter then multiplies the result by `pricing.multiplier`, which defaults to `1` and needs a gateway server on Claude Code v2.1.227 or later.

As an illustration, one million input tokens and 200,000 output tokens at the unknown-model tier cost $5 + $5 = $10, and a multiplier of `1.2` makes that $12.

All of these figures are USD estimates. When a stream ends without final token counts from the upstream, output is estimated at about four characters per token. Use the provider's usage reporting to reconcile billing.